Someone given read-only permissions on Claude Platform on AWS can pull down the actual bytes of files and skills, and is not restricted to seeing lists. File content at `GET /v1/files/{id}/content` is authorized by the same IAM action as file metadata, `GetFile`. Skill content at `GET /v1/skills/{id}/versions/{version}/content` is authorized by the same action as skill and version metadata, `GetSkill`.